A florist network's developer assumes that new builds of the order-entry helper sit in a queue until Claude's checks finish, so he plans to upload one during the holiday rush.

For this Claude Enterprise plugin, the assumption is wrong. With content scanning on, a version uploaded through the Plugins API to an unpinned organization-owned plugin (`served_version_pinned` is `false`) is normally served to members at once. A version served at once can leave members without the plugin while its scan runs and after a failed scan.

He can upload at a quiet hour, or pin the plugin first by choosing the current version with `POST /v1/organizations/plugins/{plugin_id}`, using an Enterprise Admin API key with `write:plugins`. While a plugin is pinned, a new API upload is stored and is not served until someone chooses it. Pinning is permanent: the plugin cannot be unpinned, only pinned again to the same or another version.